**Q: I thought Graph tokens for the Microsoft 365 connector last an hour and stop working off our network. True?**

Not by default. In Claude Desktop on 3P (third-party), the `continuousAccessEvaluation` attribute of the `microsoft365` entry in `managedMcpServers` defaults to `enabled`. That requests Microsoft Graph tokens that last up to about 28 hours but can be revoked within minutes. Set it to `disabled` to keep one-hour tokens. Users sign in again after you change the value. The network cutoff depends on your tenant: a token presented from outside the network is cut off when you have a Conditional Access policy on IP named locations or Global Secure Access compliant networks. Tenants without such a policy get no network-based replay protection.